**Ctrl-D doesn't unblock the prompt in my Node MCP client. Shouldn't `rl.question()` fail at end of input?**

It doesn't: in Node's `readline`, `rl.question()` won't reject on stdin EOF by itself. The TypeScript client in the "Build an MCP client" tutorial connects the interface's `close` event to an `AbortController` and hands its signal to `rl.question`, so Ctrl-D unblocks the call:

```typescript
const ac = new AbortController();
const onClose = () => ac.abort();
rl.on("close", onClose);
rl.on("SIGINT", () => process.exit(130));

message = (await rl.question("\nQuery: ", { signal: ac.signal })).trim();
```

The tutorial puts the `rl.question` call in a `try` block whose `catch` breaks out of the chat loop. The `SIGINT` line deals with Ctrl-C: in a terminal, readline takes that keystroke itself, so the handler exits at once with code 130.